**Explaining why the extension asks to control the browser**

An IT administrator at a design studio is reviewing an extension that staff want so Claude can operate websites for them. One requested permission is named `debugger`, and she wants to know what each item is for.

Claude in Chrome, the extension for paid Claude plans, requires these browser-control permissions, among others, to install and run:

- `debugger` lets Claude control the browser: clicking buttons, typing text, and taking screenshots.
- `scripting` lets it read text on webpages.
- `tabs` lets it open, close, and switch between tabs.
- `tabGroups` puts the tabs Claude opens in a separate group with a different color, distinct from personal browsing.
- `system.display` tells Claude the screen size so it clicks in the right places.
- `webNavigation` lets Claude intervene if it detects a high-risk website.

The extension is still risky despite safety classifiers, so staff should review "Use Claude in Chrome safely."